Six tasks on the Eksplane AWS/EKS platform each have a dedicated skill: trying it with no AWS account (`try-it`), installing it (`setup`), adding an environment (`add-environment`), preparing an application (`onboard-app`), shipping changes (`deploy`) and checking a Terraform plan (`review-plan`). These six make up the full skill set of the Eksplane plugin, listed in the Claude marketplace.